Oskar manages developer tooling at a company on Claude's Enterprise plan. He has set permission deny rules for Claude Code, and he fears an engineer's add-on could override them.

The add-ons are mods, TypeScript functions that change how Claude Code works, launched October 1, 2026. On Team and Enterprise plans, and on any machine with managed settings, a built-in mod called `sec-default` ("security default") loads first. It stops user-installed mods from doing risky things, and overriding permission deny rules is Anthropic's example. Oskar can view its source code to see what it restricts.

One step matters if he customizes the order. Admins can load their own mods first instead. If Oskar does so, he needs to add `sec-default` to his list to keep its restrictions.